Every night a wholesale florist receives supplier emails that must become rows in an order sheet by morning. Dmitri, the contractor automating this with the Claude API, has one demand from the owner: the job must run the same way each night, with no surprises.

A workflow is the better design here. It consists of a predefined series of calls to Claude, arranged by the developer to solve a known problem. Compared with an agent, in which Claude is handed basic tools and plans its own route, a workflow executes more predictably and more reliably, and it is better suited to specific, well-defined problems.

Converting supplier emails into order rows is that kind of problem. Dmitri defines the calls in advance: one pulls out the items and quantities, another formats them as rows, and his code runs them in that fixed order nightly.